Before a Meta or TikTok advertising tool is called, there are schemas to check, a choice to make between a read operation and a write operation, and errors to handle. The Adspirer Social Ads plugin for Claude assigns that work, along with discovering and calling the tools over its connection, to the skill `adspirer-social-ads-tools`.